At least one year separates the launch of this Claude model from its retirement: it was released on June 9, 2026, and it will not be retired sooner than June 9, 2027. Anyone recording it in a dependency inventory would enter its status as "Active (legacy)" and treat the 2027 date as a minimum. The model with these dates and this status is Claude Fable 5, called `claude-fable-5` on the Claude API.